An engineer at a print-on-demand shop needs a test token for the order server that Claude will call. He has Node.js, has run `npx @modelcontextprotocol/inspector`, and is staring at the MCP inspector's panels without knowing which button leads to a login.

The sequence is:

1. In the left sidebar, set **Transport type** to **SSE** or **Streamable HTTP**.
2. Enter the URL of the Model Context Protocol (MCP) server.
3. In the right area, after **Need to configure authentication?**, click **Open Auth Settings**.
4. Click **Quick OAuth Flow** and authorize on the OAuth screen.
5. Work through **OAuth Flow Progress**, clicking **Continue** until **Authentication complete** appears.
6. Copy the `access_token` value.

That value goes into the `authorization_token` field of the server's definition for the MCP connector, the beta feature that lets the Messages API call remote MCP tools. This procedure yields a token for testing.